Access Transparency can leave a lasting gap in a workspace that is already serving traffic. The feature records Anthropic personnel's access to your data in the Compliance API. In the organization carrying Enterprise Frontier Safeguards (EFS) customer traffic, requests sent soon after it turns on can remain uncovered for as long as they're kept. The way around this is to move that traffic to a new workspace. The behavior applies on Claude Platform, Claude Platform on AWS, and Claude Models on Google Cloud (Anthropic managed).